The clinical-trial-protocol skill's FDA clinical protocol template, from Anthropic's anthropics/healthcare repository, applies one rule to both risk and benefit information. If a package insert or device labeling from a licensed or approved product is available, it is the primary source. For an investigational product, the Investigator's Brochure (IB) takes that role. Relevant published literature can supply further information, and when the insert, labeling or IB cannot describe the risks or benefits, the discussion is drawn from published literature and referenced appropriately.